A systems technician at a hotel group is troubleshooting a colleague's complaint: after a directory refresh in Claude, user accounts looked right but permissions seemed unchanged. She wants to check what that refresh was aimed at in the first place.

The place to look is the `org_directory_resync_started` activity in the Compliance API activity feed, logged when an organization directory resync is started asynchronously:

```
GET /v1/compliance/activities?activity_types[]=org_directory_resync_started
```

This activity has an optional `sync_destinations` field, an array of strings naming the sync destinations that the resync targets, for example accounts and rbac. Reading the array shows whether rbac was among the targets of that run. The field appears on the started activity, while `org_directory_resync_completed` and `org_directory_resync_failed` do not list it. The `resync_uuid` on the record identifies the run. Because `sync_destinations` is optional, it may be missing.